**Finish** is the last button an administrator clicks when allowing the Claude Console app of Claude Models on Google Cloud (Anthropic managed) in the Google Admin console. Clicking it doesn't promise immediate access for people Google had blocked. The new settings can need up to 24 hours before they take effect, so a blocked person may have to wait before the Claude Console opens.